To get a bucket and key in place for Claude requests that pass through a vendor's coding assistant or similar product, a company starts by asking that vendor for setup instructions. This is the last step of turning on Anthropic's beta Enterprise Frontier Safeguards program through a vendor, and the vendor handles the connection. One tool is ruled out for these requests: cloud resources shouldn't be added in the Claude Console.